**Permissions in the Claude Small Business plugin**

Claude's Small Business plugin (Pro, Max, Ultra, Team and Enterprise plans) leaves existing permissions in connected tools in force. In each tool, Claude reads what the user's own account can read, and it can't see data the user doesn't already have access to. If an employee can't see something in QuickBooks today, that employee can't see it through Claude either.